**Claude Desktop gets a 404 from `/user/bootstrap` on our Claude apps gateway. URL is right. Why?**

Check whether the user's policy has opted in. The `/user/bootstrap` endpoint, which Claude Desktop fetches its configuration from, returns 404 unless the policy matching that user carries a `desktop` key. The key can be empty:

```yaml
managed:
  policies:
    - match: {}
      desktop: {}
```

Placed on the `match: {}` base layer like this, the `desktop` key opts in every policy that inherits from it. To opt in just one policy, add `desktop: {}` to that policy instead. Confirm the server version as well, because the endpoint requires Claude Code v2.1.203 or later on the gateway server. The gateway reads `gateway.yaml` once, at startup, so restart it after the edit.